# Git identity and credentials for self-hosted Claude Code sessions

Committing takes a git identity and pushing takes credentials, and a prompt from the Stop hook (the hook that fires when Claude finishes responding) provides neither. Operators of Claude Code self-hosted environments, a public beta for Team and Enterprise plans, set up both. For pushing, the choices are Anthropic-managed git or credentials supplied via git config that ships in the runner image. For the identity, the image can define `user.name` and `user.email`; the alternative is a flag passed when the runner starts, `--configure-git`.